When a bulk manual transaction or sub-transaction CSV upload to TRES Finance fails with a missing required column error, the header row is the thing to check. TRES uses exact display names for these columns, such as `Organizational Wallet` rather than `wallet_address`, in a documented column order. The TRES Finance plugin for Claude Code has a skill that records those names and that order and validates or fixes the header: `tres-upload-tx-header-validation`.